**Q: What does the memo from the ip-legal `oss-review` skill say about each package?**

The skill in Anthropic's claude-for-legal repository gives each classified dependency its own block. The block opens with the package, version and license, then the classification:

```markdown
### [package@version] — [License]

**Classification:** [Permissive / Weak copyleft / Strong copyleft / Public domain / Non-OSI / Unknown]
```

Next comes a checklist of obligations for the team's deployment model (SaaS, binary, internal or embedded), for example "Include attribution in a NOTICES file shipped with the app." A risk rating follows: Critical, High, Medium or Low. The block ends with a recommendation, which is one of five options: comply with obligations, replace with an alternative, remove, attorney review before shipping, or seek a commercial license from the vendor.